A veterinary clinic's appointment bot keeps its safety data in the clinic group's own Amazon S3 bucket. Reviewing AWS KMS on a Monday, the developer spots that the bucket's encryption key is marked for deletion and wonders whether one click will save it.

It takes two. The bucket serves as customer-owned storage for Enterprise Frontier Safeguards (EFS, in beta on Claude Platform), and undoing a scheduled key deletion works like this:

1. Cancel the deletion while the waiting period is still running. That period was chosen when the deletion was scheduled and lasts 7 to 30 days.
2. Enable the key. AWS leaves it disabled after the cancellation, so stopping at step 1 doesn't restore the bucket.

Missing the deadline is permanent. When the waiting period ends, AWS KMS deletes the key, and whatever it encrypted becomes unreadable to everyone.